**I pasted one public key from Anthropic into my config, and signature checks fail on Claude sign-in tokens. What did I miss?**

Possibly you copied a key other than the one that signed the token. For signing in with Claude (a Beta Service), fetch keys from the discovery document's `jwks_uri`, `https://identity.anthropic.com/users/jwks.json`, rather than hardcoding them. That set mixes two types: P-256 elliptic curve keys for ES256 and RSA keys for RS256. Every key is labeled with a `kid` and an `alg`. The ID token's header carries the same two values for its signing key, so read them and select the entry that matches both. Accept only the algorithm your app is set to, except during a switch.